A contributor's new helper can fail in several ways that none of the library's existing failure types describe. He also wants the message to mention the underlying cause without printing it twice when someone walks the chain of causes.

The CLAUDE.md of anthropics/anthropic-sdk-rust, Anthropic's Rust SDK for the Claude API, covers both needs. A separate family of failures is either an enum that derives `thiserror::Error` or an opaque `…Error` with `kind()`. It converts into the crate's `Error`, as `Other` unless a variant fits.

A message may include its cause. In that case `source()` skips what the message repeats, using `error::source_after`. The cause stays reachable all the same, because `Error::downcast_ref` still finds it.